**Hitting the size limit right after Claude calls a tool**

A client's own length trigger can fire at a bad moment: Claude Sonnet 5.5 has just requested a tool, and the result has not been returned. Summarizing or stripping thinking now would remove reasoning that must accompany that assistant turn on its way back to the Claude API. Sonnet 5.5 has preserved thinking, which checks thinking blocks against their conversation. The harness should return the turn with its thinking untouched, supply the `tool_result`, and postpone the summary. The rule is never to compact in the middle of a tool round.